**What's the formula behind a "caching factor" like 3.3? I want to compute the same thing from my own usage data.**

It is a ratio of two prices for the same tokens. Anthropic took the recorded token counts of Claude Opus 5.5 and Claude Sonnet 5.5 runs over 478 SWE-bench Pro problems and priced them twice.

The numerator is the uncached cost: every input token at the input price, with output tokens unchanged. The denominator is the cost as a customer's organization is metered: each request's prior prompt counts as a cache read, its new tokens count as a 5-minute cache write, and a task's first request is priced as a cache write.

The 3.3 is Opus 5.5 at `medium` effort, meaning those runs would have cost 3.3 times as much without prompt caching.